**Contacting support about a declined Claude API request**

Support is the escalation path for a Claude API request that is still declined after being reworded. The page at https://support.claude.com/en/articles/9015913-how-to-get-support explains how to get in touch. The message should include the request ID. Because rewording comes first in this sequence, the case to report is one where a rephrased version was tried and was refused as well.